**Single message input mode and background subagent costs (Claude Agent SDK)**

Single message input mode in the Claude Agent SDK has Claude Code wait for any background subagents still running when the final turn ends. What the last `result` message contains depends on how that wait ends. If the subagents finish, `total_cost_usd`, `duration_api_ms`, and `modelUsage` (`model_usage` in Python) include their work. If Claude Code stops them first, for example at the wait cap, those same fields can omit what the subagents spent after the final turn.